Claude Desktop's in-app configuration window, opened with **Developer → Configure Third-Party Inference…** after enabling Developer Mode, is divided into sections listed in its left sidebar. Each section corresponds to a group of configuration keys, the settings that end up in the profile an administrator exports for MDM deployment. The sections are meant to be completed in order, and the window validates each value as it is entered.